Can a new employee keep a donor's gift card? That is the question a recently hired development associate raises in the Claude Academy tutorial "Hire and onboard a new team member with Claude". Claude's reply is drawn from the handbook. The exchange shows Claude handling a new team member's policy question in a tutorial built on Claude Cowork.